**Q: How do I limit effort level on a model for one team? Claude Enterprise.**

Set the cap on that team's custom role. Go to Organization settings > Roles, open the role, and select the Models tab. Click the gear icon next to the model you want to limit and choose a level. That level becomes the maximum effort the role can select on that model. The cap is set per model, so repeat the step for each one you want to limit, then save the role. If the Models tab is left unconfigured, a new role can use the models enabled for the organization at any effort level.